**Q: My Claude Sonnet 5.5 requests use thinking type `between_tools`. After one fell back to Claude Sonnet 5, there was no thinking text at all. Can I fix that by setting `between_tools` on the fallback entry?**

What you saw is expected in server-side fallback (beta, Claude API), and that fix isn't available. When a Claude Sonnet 5.5 request with `between_tools` falls back to Claude Sonnet 5, the attempt runs with this setting:

```json
"thinking": {"type": "disabled"}
```

Claude Sonnet 5 returns no thinking text for that attempt as a result. An entry in a `fallbacks` list does accept a `thinking` key, but `between_tools` isn't a permitted type there. Code that reads thinking text should handle its absence after this particular fallback.